**Nested registry values that Claude Desktop never reads**

A Windows policy value can exist in the registry and still be invisible to Claude Desktop if it was written inside a subkey. Certain ADMX-based and Policy CSP tools store values that way. The app reads only values placed at the top level of its policy key, that is, directly under `HKLM\SOFTWARE\Policies\Claude` for machine policy or `HKCU\SOFTWARE\Policies\Claude` for user policy.